**Q: As far as I know, if you put two slash skills at the start of a Claude Code prompt, only the first one gets loaded. Still true?**

No, that was the behavior before Claude Code 2.1.199. Starting with that release, a stacked invocation, meaning several slash skills written one after another at the start of the prompt, loads all of the leading skills, up to 5. For example:

```
/skill-a /skill-b do XYZ
```

Here both `/skill-a` and `/skill-b` are loaded, whereas earlier versions loaded just `/skill-a`. Keep the limit of 5 in mind when you stack more skills than that.